According to the Addepar MCP listing on the Claude marketplace, Addepar differs from tools that analyze accounts in isolation because it understands the ownership structures and relationships connecting a client's complete portfolio. The listing says this understanding allows Claude to provide a consolidated household view across accounts and entities, one that includes both public and private investments.